**A teammate has the `AnthropicReadOnlyAccess` managed policy on Claude Platform on AWS. I figured she could see batch details but not pull the actual output. Right?**

She can do both. A single IAM action, `GetBatchInference`, authorizes reading a batch's metadata at `GET /v1/messages/batches/{id}` as well as downloading its results from `GET /v1/messages/batches/{id}/results`. The two routes are not split across separate actions.

`AnthropicReadOnlyAccess` contains a `Get*` wildcard, and `GetBatchInference` matches it. Two other managed policies pick up the action the same way: `AnthropicInferenceAccess` and `AnthropicLimitedAccess`. When you review who can retrieve batch output, count all three of these policies as granting result downloads.